**Changing a prompt without shipping code**

Priya manages a product support tool that routes incoming tickets with a language model. The routing instructions live as a string in the repository, so rewording one sentence means opening a pull request, waiting for CI and deploying. When a rewording goes badly, undoing it takes the same three steps.

Claude Managed Agents keeps an agent's system prompt on the server instead of in the application codebase. Each call to `client.beta.agents.update` in the Python SDK produces a new immutable version of the agent, and each session chooses which version to use. Changing or reverting the prompt therefore needs no pull request, CI run, rebuild or deployment of the running service. `agents.update` has no built-in approval workflow, so Priya's team should pin production sessions to an explicit version number and review changes to that number.